A developer's own `claude` binary gets overwritten if the real installer runs during testing of the claude-agent-sdk-python build scripts. The verify skill in that repository states the rule under the heading "NEVER run the real installer": no `bash install.sh`, and no real-network run with `latest`, `stable` or any case variant of those words. The script behind the risk is `scripts/download_cli.py`, which shells out to `curl https://claude.ai/install.sh | bash` and has a PowerShell equivalent.